**I'm supposed to roll out Claude Tag for our department. Is the Claude Academy course "Introduction to Claude Tag" where I should begin?**

Start with the admin setup guide instead, which is the starting point for people responsible for setting Claude Tag up for others in their organization. The Claude Academy course "Introduction to Claude Tag" has a different audience: knowledge workers who have recently gained access to Claude Tag in their channels. It teaches them how to hand Claude work, check the results, and make it more useful for their team over time. That makes the course a fit for your department's members once Claude Tag is installed in the workspace and they have access in a channel.